**Refusal fallback from Ruby: client side and server side compared**

Refusal fallback means falling back when a Claude API request meets a refusal. Anthropic's SDK examples treat it from two sides, and a Ruby developer can study both in `https://github.com/anthropics/anthropic-sdk-ruby`, under `examples/`.

| | Client side | Server side |
| --- | --- | --- |
| What the examples demonstrate | Registering middleware; working with fallback state | Setting the `fallbacks` parameter |
| Languages with examples | Python, TypeScript, Java, Go, Ruby, C#, PHP | Python, TypeScript, Java, Go, Ruby, C#, PHP |
| Language without examples | Rust | Rust |

The table gives a developer three things to look for in the directory. For the client-side approach, find the code where the middleware is registered and the code that handles fallback state. For the server-side approach, find where `fallbacks` is passed.

Suppose that a colleague has already built the feature in Go and offers the file as a template. Converting it line by line into Ruby is the wrong route to exact syntax. The SDKs spell things differently from one another: the beta agents namespace, for instance, is `client.Beta.Agents` in Go and `client.beta.agents` in Ruby. The Ruby repository's own runnable programs show the form that the Ruby SDK uses, so fetch those and work from them.

This advice carries over to the other languages in the table: each developer goes to the `examples/` directory of the language being written. Rust developers alone will find no refusal-fallback program there, on either side.